**How to add a tool to a working tool use setup (Python, Claude on Amazon Bedrock)**

These steps follow the Claude Academy course "Claude with Amazon Bedrock". They assume that one tool already works: a `run_conversation` function talks to Claude through a `chat` function, and a routing function named `run_tool` executes whichever tool Claude asks for.

Before starting, have the new Python function and its JSON schema ready. Every function offered to Claude in the course is paired with a schema that lists its expected parameters and their types.

**Step 1: include the schema.** Inside `run_conversation`, put the new schema in the tools array passed to `chat`. All tools travel together in a single array:

```python
tools=[
    get_current_datetime_schema,
    add_duration_to_datetime_schema,
    set_reminder_schema
]
```

**Step 2: add a case for the name.** Give `run_tool` one more conditional branch for each new tool:

```python
def run_tool(tool_name, tool_input):
    if tool_name == "get_current_datetime":
        return get_current_datetime(**tool_input)
    elif tool_name == "set_reminder":
        return set_reminder(**tool_input)
    elif tool_name == "add_duration_to_datetime":
        return add_duration_to_datetime(**tool_input)
    else:
        raise Exception(f"Unknown tool name: {tool_name}")
```

Each branch compares `tool_name` with a string and calls the matching function. The `**tool_input` expression unpacks the tool's input into keyword arguments. A name that matches no branch falls through to `else`, which raises an exception that reports the unknown name.

Those two edits, one to the array and one to the router, are the whole procedure once the tool use foundation is in place. The code above is the result of applying them to `add_duration_to_datetime` and `set_reminder` in a project that began with only `get_current_datetime`.